**Security review is coming up and I'm the one who has to prove which networks can reach our Claude organization. Must I screenshot a settings page every quarter, or is there something scriptable?**

You can script it. The Claude Admin API has IP allowlist endpoints, currently in beta, that let your own systems read the list of IP ranges your organization permits, which is what an audit job needs. The same endpoints can also change the list: dropping ranges nobody uses anymore, or adding a relocated office's address, which an enabled allowlist blocks until someone adds it. There is no separate API copy to reconcile. What the API reads and writes is the list shown on the settings page in the Claude Console or claude.ai.